A subtitle-checking agent works through a forty-episode series in one long run. The developer wants the conversation kept short without writing trimming code, yet fears that a condensed history could lose the exact spellings of character names agreed in episode two.

Two Claude Platform features cover the two concerns, and using both is worth considering for a long-running agent. Compaction automatically summarizes the conversation on the server as it approaches the context window limit. That keeps the active context small with no client-side bookkeeping.

The memory tool handles what must survive summarization. Claude writes files under `/memories`, the application stores them, and Claude reads them back on demand:

```json
{
  "command": "create",
  "path": "/memories/names.txt",
  "file_text": "Spelling: Ysolde, Marek, Dr. Okonkwo\n"
}
```

The episode-by-episode discussion can be summarized while the spelling list stays intact in its file.